A records clerk's overnight script crashed on the fortieth document, and even the finished results don't say which file each fact came from. The extraction loop in the Claude Cookbook guide "Knowledge graph construction with Claude" handles both issues with the Anthropic Python SDK. Here `extract` is its structured outputs call to `claude-haiku-5-5`:

```python
for doc in documents:
    try:
        result = extract(doc["text"])
    except anthropic.APIError as e:
        print(f"Skipping {doc['title']}: {e}")
        continue
    for ent in result.entities:
        raw_entities.append({**ent.model_dump(), "source_doc": doc["title"]})
    for rel in result.relations:
        raw_relations.append({**rel.model_dump(), "source_doc": doc["title"]})
```

Catching `anthropic.APIError` per document skips the failure and moves on. Each entity and relation is stored through `model_dump()` with an added `source_doc` field naming the document it came from.